**What the API acceptance check reports**

In a measured latency search (many speed changes compared on an eval), the API acceptance check is a small trial of one configuration, meaning one combination of Claude model, effort and thinking. It sends about twenty requests, spread over the workload's task types, to confirm that the Claude API accepts the combination. Three things are read from it: acceptance, tokens and seconds. Those readings price every configuration other than the baseline, which is the current setup and is priced from its own measured cost per request.